`REDACTED` replaces the values of seven query parameters in the fetched web addresses that Claude for M365 add-ins send to a custom OpenTelemetry collector: `AWSAccessKeyId`, `Signature`, `sig`, `X-Goog-Signature`, `X-Amz-Signature`, `X-Amz-Credential`, and `X-Amz-Security-Token`. Names match in any mix of upper and lower case. An address carried as a parameter's value, as in a link a mail filter has rewritten, gets the same treatment one level deep. Every other parameter, other tokens and keys included, is recorded as written.